**`@Claude only respond when I @-mention you`**

This instruction, sent inside a Slack thread, quiets Claude Tag in that one conversation:

```text
@Claude only respond when I @-mention you
```

Claude normally receives every reply in a thread it has joined, with no further mention needed. After the instruction, it stops following that thread. Nothing changes elsewhere in the channel, which makes this the right fix when a single busy thread is the source of the noise.